A maintenance calendar for a Claude Platform MCP tunnel, a research preview feature, should carry a recurring entry for replacing credentials, plus a rule that any suspicion of compromise triggers the replacement at once. The entry names two items, the server certificate and the tunnel token. Claude Enterprise administrators track expiry and handle compromised tunnels through different procedures.